For a debating club's Windows app, volunteer developer Amara wants the big picture to switch to whoever has the floor. She expects to write code that tracks who is talking and swaps the video by hand.

She doesn't have to. In Custom UI mode of the Zoom Meeting SDK for Windows, where the app supplies the meeting window, the active speaker element (`VideoRenderElement_ACTIVE`) automatically follows the current speaker and needs no subscription to a particular user. The partner-built Zoom plugin in anthropics/knowledge-work-plugins shows the pattern, where `pContainer` is the video container that serves as the rendering surface:

```cpp
IVideoRenderElement* pElement = nullptr;
pContainer->CreateVideoElement(&pElement, VideoRenderElement_ACTIVE);
IActiveVideoRenderElement* pActive = dynamic_cast<IActiveVideoRenderElement*>(pElement);
pActive->SetPos(rect);
pActive->Show();
pActive->Start();
```

After creating the element, Amara casts it to `IActiveVideoRenderElement*`, positions it with `SetPos(rect)`, and displays it with `Show()`. Calling `Start()` begins it, and calling `Stop()` pauses it.